Users watching a Claude reply stream in experience each token as waiting time. For a product where latency is the binding constraint, prompting aimed at shorter output deserves a higher place among the optimizations to try. The supporting figure comes from a single customer's own account rather than from a benchmark: roughly an 11% reduction in generated tokens, with quality unchanged or better. Output tokens are thus the latency lever in addition to being a cost lever.